**Q: Any stories of early Figma Make users doing something real with it, beyond Figma's own staff talking it up?**

Anthropic's Figma case study relays two examples shared by early users of Figma Make, the Claude-powered product that creates interactive prototypes or apps. In the first, a designer pitched a VC on a startup idea by prototyping it over a weekend, and the fully functional demo impressed the investor. In the second, a user brought a long-shelved concept to life with Make, and turning it interactive finally got the company talking about it again. The case study names neither user.